**I'm setting up our first Claude project. Which model am I supposed to start with?**

Anthropic's default recommendation is to start with the most intelligent generally available Claude model and use effort level to dial in performance and cost. That advice comes from "Claude models explained: choosing the best model for your use case," written by Michael Segner and dated July 24, 2026. As more latency-sensitive or cost-sensitive use cases arise, you can test lower-tier models until you find the right fit.

The article also noted the opposite route. Some organizations start with the most cost-effective model and move up through the classes until their quality bar is met. Anthropic's documentation on model selection covers both approaches.